A developer who wants to build a custom mobile video session product in React Native has a dedicated flow in the Zoom plugin for Claude, which helps plan, build and debug Zoom integrations. That partner-built plugin is published in the GitHub repository anthropics/knowledge-work-plugins. The flow is written up among the use cases of the plugin's general skill, under the title "React Native Video Sessions".